Once a hand-written Messages API loop is gone, your code no longer maintains a history array, yet the agent may still need background such as project conventions or reference material. Claude Managed Agents (beta) leaves context in your hands. To inject it, you can use any of these mechanisms: file resources, skills, or the agent's system prompt.